**Q: I want to try Claude Cowork, but I don't see a Cowork tab on my home page. Am I in the wrong place?**

Not necessarily. You start Claude Cowork by opening either the Claude desktop app or claude.ai and signing in. If the home page shows a Cowork tab, select it. If there is no such tab, simply start a new conversation and work from there. One thing to consider when choosing between the two entry points: use the desktop app when the task involves files stored on your computer. From the new conversation, you can type `/setup-claude` and press enter for a guided setup.